A support lead keeps copying messages out of Slack and pasting them into Claude, then retyping the resulting bug reports into GitHub. He wants Claude to see current information and file the reports directly.

What he needs is an MCP server. Model Context Protocol (MCP) connects Claude to third-party tools, and Anthropic's article "Extending Claude's capabilities with skills and MCP servers" (December 19, 2025) says it extends what Claude can access and use.

Two of the uses Anthropic recommends match his problem. The first is real-time data access: searching Notion pages, reading Slack messages and querying databases. The second is actions in external systems: creating GitHub issues, updating project management tools and sending notifications. An MCP connection to Slack would cover the reading, and one to GitHub would cover creating the issues. Written instructions alone would not solve this, since what he lacks is access.